**Avoiding references to material that was never supplied**

A reference is only useful if it leads to a real place in a real document. An application that shows users where an answer came from needs every pointer to land in material that was actually sent to Claude. The tool for this in the Claude API is the citations feature, available on all current Claude models. Its citations never name a document or a location outside the valid sources given in the request, and that property counts in its favor when compared with getting citations through prompting.